One fixed set of token prices gives the wrong Claude API cost in two cases. If a response's `usage.speed` field reads `"fast"`, the calculation needs the fast mode rates. If the model is Claude Haiku 5.5, the rate depends on how long that request's prompt is, and tokens read from or written to the prompt cache count toward the length; those rates are found under long context pricing.